A screenshot of a document attached to a prompt goes uninspected when a Claude Enterprise organization's AI security server checks that prompt, because content existing only as an image isn't delivered to it. The server can get an attachment's metadata and the text extracted from it, with no raw bytes of the file or image. Even for a document, coverage may be partial: the transcript might include just the portions Claude reads as text. These limits belong to the prompt frames, the prompt-check payloads, of Inference hooks.